A custom user attribute in Google Workspace lets a Claude organization using SSO change its email domain while users stay on their existing accounts. The admin verifies the new domain in Claude, leaves the old domain verified, and has Google keep sending users' current addresses through the attribute. Google directory sync (SCIM) rules this method out, since it always sends the primary email. Organizations using directory sync should keep the old domain as the primary email for Claude users and add the new domain as an alias.